**Q: Our enforcement posture changed last quarter and I'd like to go through the ip-legal setup again. Won't that silently wipe the profile we already have?**

No, the overwrite isn't silent. The cold-start-interview skill of the ip-legal plugin in anthropics/claude-for-legal tells Claude to re-interview you and show a diff before it overwrites the existing practice profile, the CLAUDE.md file that records how your practice does IP work. You can trigger the re-run with the flag:

```
/ip-legal:cold-start-interview --redo
```

An explicit request works too. Saying "let's redo the interview" or "my enforcement posture changed" leads to the same handling: the interview runs again, and the diff appears before the overwrite.